**Same code, two log entries: one `linked_organization_billing_unavailable` arrived instantly, another mid-answer. Same problem?**

Probably not. In Claude Platform OAuth linked billing (beta), the timing of this Claude API error changes what it means.

Before a reply starts, Anthropic can't bill the customer's organization, for example because it's suspended. The response gives no reason, so ask the customer to check their Claude account and their billing status with Anthropic.

After Claude has started a reply, the organization's credit usually ran out, though a suspension can cut a reply as well. Ask the customer to buy credits on their Billing page or to check their account.

For requests that aren't streamed, both situations return an HTTP `402`. Pass along both pieces of advice in that case.